**Q: What actually happens when I tell Voyage that my text is a query or a document?**

That choice is made through the `input_type` argument, available both in the `voyageai` Python `embed()` method and in Voyage AI's HTTP API. The embeddings guide in Anthropic's Claude Cookbooks explains that it defaults to `None`, in which case the embedding model encodes your text directly. If you set it to `query` or `document`, Voyage prepends a special prompt to the input text and sends the extended input to the embedding model. For example:

```python
result = vo.embed(texts, model="voyage-2", input_type="document")
```

Here `vo` is a `voyageai.Client()` and `texts` is a list of strings.